**Q: We gave our identity provider a short label when we registered it with Anthropic. I assume that label is what gets compared to the token's issuer claim. Is that how it works?**

No. In the Anthropic Terraform provider's `anthropic_federation_issuer` data source, that label is the `name` attribute, which is an admin-chosen slug identifier for the issuer.

The comparison uses a different attribute, `issuer_url`. It holds the value of the `iss` claim, the field in a JSON Web Token (JWT) that states who issued it. Incoming JWTs must match `issuer_url` exactly. If you want to confirm what your identity provider's tokens need to carry in `iss`, read `issuer_url` from the data source and compare the two strings.